**How to write a gentle invoice reminder, following the invoice-chase model**

These steps are drawn from the gentle-reminder example in the invoice-chase skill, part of Anthropic's Small Business plugin. The example addresses a customer who has a good payment history and one overdue invoice.

1. **Put the invoice in the subject line.** The sample follows the pattern "Quick reminder: Invoice #[number] for [amount]".
2. **State the basics first.** Give the invoice number, the amount and the date it was due, and say that the payment hasn't come through yet.
3. **Treat the lateness as an oversight.** The example credits its effect partly to an opening that assumes the customer simply missed the invoice. Nothing in it accuses. The sample email includes the words "I know things get busy".
4. **Offer an easy out.** A line such as "if it's already on its way, please disregard" lets a customer who has already sent payment set the message aside.
5. **Include one payment link.** The example lists a single call to action, meaning one thing the reader is asked to do, as a reason the email works. Here that action is paying online through the link.
6. **Close with thanks and an opening for corrections.** The sample ends: "Thanks so much, and let me know if anything looks off on the invoice." The owner's name follows as the signature.
7. **Keep it brief.** According to the example, the reminder works because it is short and carries no lecture and no policy statement.

The plugin's README says that every skill pauses before taking action, so nothing sends without the owner's say-so. It also warns that the plugin does not provide financial, tax, legal or HR advice, and that the owner, and where appropriate a qualified professional, should review all outputs before use.